**Justifying a runtime type check in the Rust SDK**

Four cases escape the limits on runtime type checks: a `null` check on an optional value, a value deciding a security or permission question, a tool runner parsing a model's tool input into the tool's declared type, and a read into an error body that may not be an object, where it would otherwise throw. Other checks must be needed for the code to proceed, and the PR must say what real input arrives and whether the SDK checks that value elsewhere. Idiom, robustness and review-bot findings don't qualify. Anthropic's anthropic-sdk-rust CLAUDE.md sets these limits with its "parse, don't validate" rule.